**Q: Just give me a working curl for uploading a plugin. I tried `-F files=@...` with no luck.**

The part name needs brackets: Create Plugin reads multipart parts named `files[]` and does not read a part named plain `files`.

```bash
curl https://api.anthropic.com/v1/organizations/plugins \
    -H 'Content-Type: multipart/form-data' \
    -H 'anthropic-version: 2026-10-21' \
    -H "Authorization: Bearer $ANTHROPIC_API_KEY" \
    -F 'files[]=@/path/to/file'
```

`$ANTHROPIC_API_KEY` must hold an Admin API key with the `write:plugins` scope. Send either one part per file or a single `.zip` or `.plugin` archive, and include the manifest, `.claude-plugin/plugin.json`. The Plugins API works for Claude Enterprise organizations only, not for Claude Platform (Claude Console) organizations or those with HIPAA readiness enabled.